**Down to the reserve, with work still ahead**

When the money or time for testing faster Claude API setups on an eval shrinks to what was held back, searching stops, but the two results are still chosen and everything through the final re-run still happens. The same holds when the target is met, and when every lever has been measured and both the sweep and the combinations have run, which is what a finished plan means. These three endings of a measured latency search all keep the closing stages.